The Account Intelligence Agent in Anthropic's agent-sdk-workshop has a default test prompt: "Brief me on Pelledryn Data Sciences (A-2201) before Friday's renewal call". Three more prompts are suggested for exercising the agent on its mock accounts:

- "Review all four accounts with upcoming renewals. Which needs attention first?"
- "Is Azurite Clinical Networks (A-3340) salvageable or should we expect churn?"
- "What's the upsell play for Glasswick Content Works (A-1908)?"